**Briefing: scope descriptions and API lists in Zoom's classic OAuth reference**

The Zoom plugin for Claude, published in anthropics/knowledge-work-plugins, carries a list of Zoom's classic OAuth scopes taken from developers.zoom.us/docs/integrations/oauth-scopes/. Each scope, a named permission for an app, has a one-line description and a list of associated APIs. In several entries the list tells more than the description, or something different from it.

- **`crc:read:admin`.** This Conference Room Connector (CRC) scope has "read" in its name and is described as "View and manage CRC configuration". One API is attached: Get participant identifier code.
- **`crc_account:write:admin`.** The description reads "View and manage Cisco/Polycom rooms account setting", while the only listed API is Update Cisco/Polycom Room Account Setting. The Get counterpart appears under `crc_account:read:admin`. Both APIs appear together under `crc_account:master`, which concerns all sub accounts.
- **`contact_center_routing_profile:write:admin`.** Although this Zoom Contact Center scope is described as "Edit agent routing profile", half of its six APIs concern consumer routing profiles. Both kinds of profile can be created, updated and deleted.
- **`contact_center_flow:write:admin`.** Two words, "flow write", make up the description. The APIs behind them edit, import, publish and delete a flow, and add or remove flow entry points.
- **`contact_center_messaging:read:admin`.** "Get message" stands for three history APIs: List message history, List email message history and List work item message history.
- **`contact_center_messaging:write:admin`.** Here description and list agree closely. The description is "send message" and the API is Send a message.